**Q: Working from home today, and Claude Code's `/login` says `Could not resolve gateway host <host>`. My teammate gets `Could not resolve the configured HTTP proxy`. Is the gateway down?**

Both errors are name lookups failing on your own machines, typically because they aren't on the corporate network. Yours means the laptop can't resolve the internal DNS name of the Claude apps gateway, so connect to the company network or VPN and retry `/login`. Your teammate's means the hostname in `HTTPS_PROXY` or `HTTP_PROXY` doesn't resolve. Connecting to the network or VPN and retrying is the remedy there too, or they can fix the proxy URL in that variable if it's wrong.